Directly shared skills and plugins in Claude are the ones that a colleague shares with a particular user. They don't appear in the unified directory, where users browse skills, connectors, and plugins. They go straight to the recipient's skills list, and plugins shared this way are listed under "Shared with you" in Customize > Plugins.